**Question: In Claude Managed Agents, does a declined request throw an error, or does the agent just keep going?**

Neither describes it. In Claude Managed Agents, a refusal (a request that a safety classifier declined) ends the agent's turn, and the session goes idle. The sign of the refusal is on the idle event.

Inspect two fields on that event: `stop_reason` and `stop_details`. If either one has the type `refusal`, treat the turn as refused. Check both, because a match in either is enough. Code that reads every idle event as "the agent finished its work" will mistake a refused turn for a completed one.